**How to use Claude fast mode on Microsoft Foundry**

Fast mode runs a Claude model with faster inference for higher output tokens per second. On the Claude API and the Google Cloud platforms, a Messages API caller opts in with `speed: "fast"`. Microsoft Foundry handles the choice differently: the deployment sets the speed.

1. **Match the model to the hosting type.** Microsoft Foundry (hosted on Azure) offers fast mode for Claude Opus 5.5. Microsoft Foundry (hosted on Anthropic) offers it for Claude Fable 5.2 and Claude Mythos 5.2. In both cases the status is available and the API is the Messages API.

2. **Rule out Claude Opus 5.6.** Fast mode for that model is not listed for either Foundry hosting type, nor for the Claude API. It is offered on Claude Models on Google Cloud (Anthropic managed) and Claude Models on Google Cloud (Google managed).

3. **Use the fast mode model ID.** Foundry gives fast mode separate model IDs with the suffix `-fast`. For Claude Fable 5.2, the ID is `claude-fable-5-2-fast`.

4. **Send requests to a deployment of that fast mode model.** Omit the `speed` parameter. When porting a Messages API request from the Claude API, delete `speed: "fast"` from it.

5. **Skip the beta header.** The `fast-mode-2026-02-01` header is required only for Claude Opus 5 in the Messages API. None of the three models with fast mode on Foundry needs it.

To fall back to standard speed after a rate limit error on Foundry, retry on a deployment of the standard model. Requests at different speeds do not share cached prefixes, so that retry misses the prompt cache.